**Q: Having a model take notes during an incident sounds like a minor convenience. Is it really worth setting up?**

Anthropic rates it highly. In "Preparing your security program for AI-accelerated offense", it calls the role of incident scribe and parallel investigator the least glamorous application of frontier models to security work, but probably the highest-impact one. The role covers more than note-taking. During an active incident the model can take contemporaneous notes, timestamp artifacts as they are collected, and pursue independent investigation tracks the responder has not gotten to yet. Once the incident closes, it can draft the postmortem from the transcript.